**Postmortem: a coding agent that ran out of room after a model upgrade**

**What happened.** A Go service that runs an agentic coding loop was switched from Claude Sonnet 5 to Claude Sonnet 5.5 on the Claude API. The team changed the model ID and kept two inherited settings: `xhigh` effort and a small `MaxTokens`. Long tasks started ending with incomplete replies.

**First cause: a miscounted limit.** The team had sized `MaxTokens` from the length of visible replies. On Claude Sonnet 5.5, thinking draws on that same limit whether or not the thinking content is returned, so the number has to hold both the thinking and the answer. `MaxTokens` is the Go and C# spelling of `max_tokens`; Java and PHP write `maxTokens`.

**Second cause: an untested effort level.** Effort, the parameter that controls token spending, was copied from the old configuration. Claude Sonnet 5.5 calibrates its levels differently from Claude Sonnet 5, so an identical label does not deliver an identical amount of thinking. Nobody had checked whether `xhigh` improved results, and on Claude Sonnet 5.5 `xhigh` and `max` belong only where evals show a quality gain.

**Corrective actions.**

- Set `MaxTokens` to 128,000, the maximum for Claude Sonnet 5.5 and the value advised for agentic coding, and stream the response.
- Run well-specified tasks at `medium` and send harder or longer ones to `high`. These starting points apply to agentic coding and to multistep tool use.
- Make a fresh effort sweep on the team's evals a required step before the Claude Sonnet 5.5 settings are finalized.